**Questions about compaction and history safety on Claude Fable 5.1**

*Background: compaction shortens a long conversation by condensing it. The Claude API's prefix check passes a thinking block only while the system prompt, tools and messages ahead of it are unchanged.*

**My harness rewrites the oldest turns as a summary. What should it do instead?**
Hand the job to server-side compaction or context editing. In-place summaries alter what precedes the remaining thinking blocks, and those blocks then fail the prefix check.

**Is client-side compaction still possible?**
Yes. One approach discards the entire history and sends exactly two things: one summary message and the new user turn. No thinking block is carried forward, so the check has nothing to reject. Claude Fable 5.1 does its thinking anew from the compacted conversation.

**Does compacting as early as possible make sense for cost?**
It can be the wrong trade-off between cost and intelligence. Reading from the prompt cache on Claude Fable 5.1 costs 2.5 percent of that model's input price, or $0.25 USD per million tokens. That figure belongs to this model, since cache read pricing differs across models. Experiment with compacting later.

**How can I tell whether my harness edits history without my knowing?**
There are two tests. The first is to run a session with `prefix_mismatch_behavior: "drop_block"`, set under `thinking.block_binding` with the `thinking-binding-controls-2026-08-01` beta header, and log `input_transformations`. The second needs no special setting: capture the precise requests from several normal turns and verify that each one is identical to the previous request up to the newly appended turns.